Five sessions and one memory store feed the Dreaming example in Anthropic's Code with Claude 2026 workshop "Agents that remember". Three of the sessions are seeded history, and the other two were run with memory attached. The store goes in through one `--input` flag shaped as `{"type":"memory_store","memory_store_id":...}`, and the sessions go in through a second shaped as `{"type":"sessions","session_ids":[...]}`. A steering prompt is added with `--instructions`, and `--format json | jq -r .id` captures the dream ID. The command that takes these flags and launches the Claude Managed Agents consolidation job is `ant beta:dreams create --model claude-opus-4-7`.